A Claude Max, Ultra, or Team subscription never picks up the bill for API usage once the linked Claude Console organization has spent all of its credits, both included and purchased. Requests are stopped instead, pending the next monthly credit, unless the organization is invoiced through Anthropic sales. A developer who doesn't want to wait can buy credits or enable auto-reload at `platform.claude.com/spending/billing`, the Billing page in the Console.